Jonas builds an internal admin dashboard and wants a green confirmation banner to appear after someone cancels an outstanding invitation. He needs to know what the server sends back so that his code has something definite to check.

A successful call to the Claude API's Delete Invite endpoint, `DELETE /v1/organizations/invites/{invite_id}`, returns an object with three fields. The `type` field names the deleted object type, and for Invites it is always `"invite_deleted"`. The `invite_id` field is a string. The `id` field is also a string holding the ID of the Invite, but it is deprecated in favor of `invite_id` and always carries the same value.

For the banner, Jonas can test that `type` equals `"invite_deleted"` and display the value of `invite_id` to show which pending invite was removed.